A property management company uses a vendor with a separate address per region, such as `east.rentals.example` and `west.rentals.example`. Lena, their administrator, wants one key to work everywhere. She entered a wildcard, and now the regional addresses get the key but plain `rentals.example` does not.

The cause is how `allowed_hosts` works on a Claude Tag Bundle credential, the secret that Claude Tag adds to a session's requests to an outside service. In the beta Claude API endpoint `POST /v1/organizations/claude_tag/bundles/{bundle_id}/credentials`, this field lists 1 to 100 hosts. Each entry is either a hostname or `*.` followed by a domain. A `*.` entry covers the hosts under that domain and not the domain itself.

To cover both, Lena's credential needs two entries:

```json
"allowed_hosts": ["*.rentals.example", "rentals.example"]
```